**`CLAUDE_CODE_ENABLE_TASKS`**

`CLAUDE_CODE_ENABLE_TASKS` is the environment variable that selects which task-tracking tools Claude Code provides, in sessions that have such tools. By default, Claude Code supplies the four Task tools: `TaskCreate`, `TaskUpdate`, `TaskGet`, and `TaskList`. A value of `0` replaces them with the legacy `TodoWrite` tool.

```bash
export CLAUDE_CODE_ENABLE_TASKS=0
claude
```